**Five mistaken beliefs about Claude Mythos 5.2, corrected**

*"One model ID works on every platform."* It nearly does. `claude-mythos-5-2` is the ID on the Claude API, on Microsoft Foundry, and on both the Google managed and Anthropic managed versions of Claude Models on Google Cloud. Amazon Bedrock (bedrock-runtime) uses `global.anthropic.claude-mythos-5-2`.

*"A 1M context window means a 1M-token answer."* These are separate limits. Claude Mythos 5.2 has a context window of 1M tokens, and its output on the synchronous Messages API is capped at 128K tokens.

*"The 300k beta header lifts that cap."* The `output-300k-2026-03-24` header is a beta for the Message Batches API, where it permits up to 300k output tokens. The supported models are Claude Opus 5.5, Opus 5, Opus 4.8, Opus 4.7 and Opus 4.6, Claude Sonnet 5.5, Sonnet 5 and Sonnet 4.6, and Claude Haiku 5.5. Claude Mythos 5.2 is absent from that list.

*"Thinking is controlled with a token budget."* The manual `budget_tokens` mode is extended thinking, found on earlier models. Claude Mythos 5.2 uses adaptive thinking, in which the model chooses how much to think and the effort parameter steers that choice.

*"Cache reads cost a tenth of the input price."* That holds only for some models. A prompt cache read costs 2.5% of base input on Claude Mythos 5.2, Fable 5.2, Mythos 5.1 and Fable 5.1. It costs 5% on Claude Opus 5.6, Opus 5.5, Sonnet 5.6 and Sonnet 5.5. The 10% rate applies to the remaining models.